**Why provisioning stalls when a Claude Enterprise organization has no free seat**

If every seat in a Claude Enterprise organization's allocation is taken, a newly provisioned user can't finish being added, and the process stays incomplete until an owner buys another seat. With a seat to spare, nobody has to assign it by hand, because the new user gets an Enterprise seat on arrival. This is how seat assignment behaves under the current single-seat model for users who come in through JIT or SCIM provisioning.